**API ownership (Anthropic connector directory)**

API ownership is the criterion in Anthropic's connector directory review that concerns whose APIs an MCP server calls. The server must call the author's own first-party APIs, or APIs that the author legitimately proxies. In addition, the domain of the MCP server should match the author's service. It is one of the server-level checks that reviewers make beyond the design of individual tools.